Claude Cowork appears in Claude Academy's nonprofit marketing tutorial in the hands of an operations lead. Her organization employs no marketing staff, so she is the one with a year-end campaign to plan. She has five hours a week for the job, and the tutorial shows her using Claude Cowork to plan the campaign within that limit.